No warning appears when Helm meets the same key twice in `values.yaml`, and only the last block survives. For the Claude Enterprise MCP tunnel chart, this means that a new setting such as `strategy` goes inside the `gateway` key already in the file, not under a fresh `gateway` at the bottom. To see the full set of values that the chart offers before editing, pass the chart's address to `helm show values`.